**Q: I run a housing clinic and have almost no time this week. What's the fastest way through the legal-clinic plugin's setup, and what do I get from it?**

Choose the quick option when the cold-start-interview skill, the setup interview of the legal-clinic plugin in Anthropic's claude-for-legal repository, asks "Quick or full?" It takes about 2 minutes and covers only the basics: your practice area or areas, your jurisdiction and your supervision model. Working defaults are supplied for client-letter format, IRAC scaffolding and deadline cadence. On this path the skill has Claude write the clinic's configuration file with `[DEFAULT]` markers on everything you weren't asked about. Its closing message adds that when a skill's output feels off, the cause is usually a default you should tune.